# A design campaign under the binder-gauntlet skill, in order

The binder-gauntlet skill (Anthropic's anthropics/life-sciences repository) runs its checks on designed protein binders throughout a campaign, in this sequence.

**Before the first round.** State the A4 consensus rule. A predictor used for selection joins the design objective, and a check adds evidence only if the design loop did not optimise against it. At least one predictor or protocol is therefore held back for the final pass.

**Early.** Run the positive and negative controls (A3) through the same pipeline as the designs, and rerun them through each protocol on its first use, so every later number has a reference.

**From round one.** Keep a running "set aside, and why" log. Dropped candidates are part of the deliverable, each with its reason.

**Every selection or refinement round.** Run the cheap checks on the shortlist: sequence liabilities (above all labile motifs inside the interface), A280 measurability, pI and charge patches, hydrophobic patch on the free (non-interface) face, low-complexity or poly-residue runs, a self-association co-fold, and designability/sequence recovery. The current top N also get an out-of-objective re-prediction with pose agreement, a monomer refold and the partner-superposition blocker test. The results decide what to keep, drop, mutate or redesign.

**Before the final pick.** Leads receive the expensive checks: the full paralog/ortholog/decoy panel (A6), binding-dead mutants (A7), full-length-target refolds (A9) and any MD (A10).

**At write-up.** Topic 1 of the validation dossier says which checks steered selection and which stayed independent. The set-aside log becomes topic 8. Anything not checked is listed as not checked, with the reason, under the principle "Not run ≠ passed."